**Rotating an agent session's GitHub token on Google Cloud: where does the workspace ID go?**

*We use the Anthropic-managed option on Google Cloud. I can't tell how to name our project and workspace, or how to authenticate.*

Both go in the URL path. On Google Cloud (Anthropic managed), the Managed Agents beta endpoint Update Session Resource is called like this:

```bash
curl https://claude.googleapis.com/v1/projects/$ANTHROPIC_GOOGLE_CLOUD_PROJECT/locations/global/workspaces/$ANTHROPIC_GOOGLE_CLOUD_WORKSPACE_ID/invoke/v1/sessions/$SESSION_ID/resources/$RESOURCE_ID \
    -H 'Content-Type: application/json' \
    -H 'anthropic-version: 2026-10-21' \
    -H 'anthropic-beta: managed-agents-2026-04-01' \
    -H "Authorization: Bearer $(gcloud auth application-default print-access-token)" \
    -d '{
          "authorization_token": "ghp_exampletoken"
        }'
```

The host is `claude.googleapis.com`, the location segment is `global`, and the usual `/v1/sessions/...` path follows `/invoke`. The bearer token comes from `gcloud auth application-default print-access-token`. The `anthropic-version` and `anthropic-beta` values match those in the direct Claude API example. Token rotation currently works only for `github_repository` resources.